**Sign-off sheet: confirming that a beta MCP tunnel replacement is complete**

Use this sheet in Claude Enterprise after replacing an MCP tunnel whose page read "This is a beta tunnel". Tick the seven lines in order, and do not tick a line while an earlier one is open.

1. The new tunnel is set up.
2. The new connectors are added, and the old ones are still in place.
3. Members have moved to the new connectors.
4. The old connectors are removed. This is the earliest point at which they may go.
5. Every old install is stopped.
6. The old tunnel is archived.
7. The old credentials are deleted.

**Evidence for line 5** depends on how each install was deployed.

- *Argo CD:* automated sync was turned off before anything else. The deployment was scaled to zero with `kubectl scale`, and `kubectl wait --for=delete pod --timeout=330s` ran with neither `helm uninstall` nor the `&&` that precedes it. The install's Application was deleted after the pods were gone.
- *`kubectl apply`:* the same scale and wait commands ran, also without `helm uninstall` and its `&&`. With the pods gone, the resources in that install's manifests were deleted from the cluster.
- *Docker Compose:* `docker compose down` ran in the old install's directory. Had it run in the directory of `mcp-tunnel-3`, the new install, it would have acted on the replacement. The old renewal job no longer appears in the host's schedule.

**Evidence for line 6** is gathered before the click, since an archived tunnel cannot be restored. The Owner confirms that the open tunnel is the one with the old domain and then selects **Archive** in its three-dot menu. The sheet has no line for revoking connect or setup tokens first, because the old tunnel has none.